A Helm rollout of a Claude Enterprise MCP tunnel adds a pod, and the cluster needs space for it. Verify that space when the new pod sits in `Pending`. Cluster room and tunnel capacity are separate checks: tunnel capacity, together with the tunnel client's connection, is what to examine for a pod that is `Running` yet not Ready. When the status has no dedicated remedy, find the problem the pod description names, fix it and apply the change. The description comes from `kubectl -n mcp-tunnel describe pod <pod>`.